**Anthropic account team: two cases to raise before assigning a bucket**

Your Anthropic account team should hear from you before you select or attach a Google Cloud Storage bucket for Enterprise Frontier Safeguards (EFS, beta) in two cases. The first is wanting more than one bucket or many workspaces. Anthropic limits both, and past a limit data doesn't arrive in the bucket while the Claude Console displays no error. The second applies to Claude Models on Google Cloud (Anthropic managed) when your organization uses Legacy Zero Data Retention, as Sealed Safety Data might go to Anthropic-managed storage at first.